**Is there a way to script user and key management for my Claude organization instead of clicking through the Console?**

Yes, that is the job of the Admin API on Claude Platform. It gives you programmatic control over an organization's members, workspaces, invites, and API keys, work that you would otherwise do by hand in the Claude Console. Teams typically use it to automate onboarding when people join and offboarding when they leave, to manage who has access to which workspace, and to audit API keys.

Two kinds of organization can use it: Claude Console organizations and Claude Enterprise organizations. Check which kind you have before you build, because the details differ between them. The organization roles, for example, are not the same.